**A 400 error while paging through Managed Agents sessions**

When a paginated `GET /v1/sessions` request in the Claude Managed Agents beta returns a 400 error, two changes between requests are worth checking. One is a switch of sort direction, such as sending `order` as `asc` with a cursor that came from a `desc` request. The other is a `created_at` filter edited so that the cursor's position falls outside it. Adjusting `limit` or any other filter is allowed mid-pagination. The sort restriction exists because the opaque `page` cursor stores the `order` it was created under.